Dmitri does quality assurance for an online shop and has been asked to draft review criteria for an automated reviewer. He has a blank page and no idea how to group them.

The "Custom PR Review Checklist" workflow in the Claude Code Action solutions guide (`docs/solutions.md` in `anthropics/claude-code-action`) gives him a model. Its sample checklist, placed in the `prompt`, has four sections: Code Quality, Testing, Documentation and Security. Sample items, one from each in that order, are "DRY principle followed", "Test coverage > 80%", "CHANGELOG.md updated" and "No hardcoded credentials". The checklist is meant to hold team-specific criteria, so Dmitri can write in his shop's own.

The workflow allows two tools through `claude_args`, one for inline comments and one for the `gh pr comment` command:

```yaml
claude_args: |
  --allowedTools "mcp__github_inline_comment__create_inline_comment,Bash(gh pr comment:*)"
```